A build engineer, Yusuf, wrote a Claude Code hook that inspects a file path before Claude's file tool opens it. His monorepo is full of symbolic links, so his script follows each link itself, and he can't be sure that the file it checked is the file that gets opened.

Claude Code 2.1.359 (January 5, 2027) added the `bindResolvedPaths` option for this case. It is available for PreToolUse hooks, which run before a tool call, of the command and HTTP kinds. With the option, two things happen. The hook receives `resolved_paths`, the paths that symbolic links lead through. The file tool call then opens only those paths. Yusuf can drop his own link-following code, apply `bindResolvedPaths` to the hook and have the script decide from `resolved_paths`, knowing the call is limited to what it was shown.